**Keeping a record of what an agent did**

After stopping an agent that behaved unexpectedly, you may want to read back through its events while making sure nothing more is sent to the session. Claude Managed Agents (beta) allows that only once the session has gone `idle`, since a running one can be neither archived nor deleted. Deleting would be the wrong step at this point: the record, events and sandbox would be gone for good. The operation that retains the history and refuses new events is archiving the session.